A platform offering Enterprise Frontier Safeguards (EFS) can get a record of Anthropic personnel accessing its data. On Claude Models on Google Cloud (Anthropic managed), Claude Platform on AWS, and Claude Platform, that record gets enabled workspace by workspace within the organization carrying customer traffic, and once enabled it stays on permanently. The record is part of the Compliance API and is called Access Transparency.